`runner.pushMessages(...)` performs a take-over in the TypeScript Claude SDK tool runner (beta), denying a tool call from the loop. Examine the call in the yielded message, then send the assistant message and a `tool_result` for every call yourself:

```typescript
runner.pushMessages({ role: "assistant", content: message.content }, { role: "user", content: toolResults })
```

Pushing only the assistant turn leaves the tools running, and the number of turns should be limited. The technique is not portable: in Python and C# the function still runs after a take-over, and Go has none, so agents in those three SDKs gate inside the function.